# Annotated example: turning Plugins API errors into operator messages (TypeScript)

A release tool for a Claude Enterprise organization should tell its operator what to do next. This function takes the HTTP status and parsed error body from a Plugins API upload or served-version change.

```typescript
function advise(status: number, body: any): string {
  const details = body.error.details ?? {};
  switch (details.error_code) {
    case "plugin_name_taken":
      return details.plugin_id
        ? `Name held by ${details.plugin_id}. Check its created_by.`
        : "Name taken. Upload under another name.";
    case "scan_pending":
      return "Scan still processing. Retry once it finishes.";
    case "scan_failed":
      return "Scan blocks this version. Choose another.";
    case "unsupported_charset":
      return "Remove or change the Content-Type charset.";
    case "registration_pending":
      return "Files stored. Skills not yet available to members.";
    default:
      return `HTTP ${status}, request ${body.request_id}`;
  }
}
```

`plugin_name_taken` (409) means the marketplace already holds the name. The function does not upload to the holder automatically, since someone else might have made it. The operator gets the plugin, reads `created_by` (`null` if no creator is recorded), and uploads versions only if it is the intended plugin. Otherwise a new name is needed.

The scan codes have different statuses. `scan_pending` (409) appears while the version's `content_scan` reads `processing`. `scan_failed` (400) means the version cannot be served.

`unsupported_charset` (400) arises on an upload or `validate_archive` when `Content-Type` names a charset outside UTF-8, ISO-8859-1, and US-ASCII. Naming no charset is accepted.

`registration_pending` (503) is a partial success, so its message states both halves: storage worked, and the skills could not yet be made available to members.